After upgrading her company's Claude apps gateway, an administrator heard that designers were seeing more MCP servers than the day before, though nobody had edited the configuration. Her gateway was set to `policy_mode: layered`, and that setting's meaning changed in Claude Code 2.1.321 (November 9, 2026). In layered mode, managed MCP servers began to add up over every policy that matches, and a policy written with `match: {}` counts among them. A user matched by a design policy and by a `match: {}` policy is served the managed MCP servers from both. The release warned that a gateway already on layered mode serves more after the upgrade. Anyone running that mode should read through each policy's managed MCP servers, including those under `match: {}`, with the combined total in mind.